**Practice problems: can this eval be climbed?**

Each problem describes a Claude-powered app about to be tuned in rounds against a fixed eval. A rep is one repeated run of the eval.

**Problem 1.** You plan to tune the instructions for an agent's memory store. You disable the store, rerun, and the score hardly moves. Should you begin?

*Answer.* No. This ablation shows the eval does not measure the memory mechanism, so no tuning of it will appear in the score.

**Problem 2.** Slice A gives widely scattered baseline scores from rep to rep. Slice B stays steady with few reps. Which is the better choice, other things equal?

*Answer.* Slice B. The rule is to maximize signal per token, and low variance at small rep counts is part of that. On slice A a win cannot be separated from variance unless you raise reps.

**Problem 3.** Your prompt stochastically builds a retrieval index, once per variant, and all reps query that one index. Does the remedy from Problem 2, more reps, expose all the noise?

*Answer.* It does not. Reps and their confidence intervals capture only the noise of scoring a fixed build. The build's own run-to-run variance is drawn once per variant, passes every gate unseen, and may be the bigger of the two.

**Problem 4.** In one real climb, rescore noise on the train mean was near ±1.4, and three builds of an identical prompt spanned ~7 points. All edits were compared with a single baseline build. What did the loop learn?

*Answer.* It could not distinguish any edit from the default prompt.